An airline's crew-scheduling team is writing a help-desk runbook with a single entry, "plugin missing after the repository synced." Tickets describe two different symptoms, though: some staff are still on an older version, and others cannot find a brand-new plugin at all.

When content scanning is on in a Claude Enterprise organization, files that the scan cannot check lead to two outcomes in a plugin marketplace synchronization, so the runbook needs two entries.

- **The plugin already exists.** If the synchronization finds the problem, it skips the update. The served version, meaning the one members receive, stays the same.
- **The plugin is new to the marketplace.** It is stored, but its scan ends `errored`, and that state withholds it from members.

Running the Plugins API's `validate_repository` or `validate_archive` beforehand does not rule out either case, because validation reports no error for such files.